**Q: Does the Optimization Function Selection skill in Anthropic's bio-research plugin say anything about how I phrase my work, or about whether I personally care about the project?**

It covers both in its key principles. "Align Communication" says that your words should signal your evaluation framework, the set of metrics by which you want the project judged. For paper abstracts, the skill links verbs like "reveals" to basic science, "enables" to technology, and "solves" to applications. The other principle, "Match Project to Values," advises choosing a project that fits your own values as a scientist. The reason it gives is that "life is too short for misaligned work."